**Q: Our internal eval jobs get refused in the Google Cloud project where we turned on Enterprise Frontier Safeguards. They don't send any user profile header. Is this a bug?**

That behavior is expected. On the models that Enterprise Frontier Safeguards (EFS, in beta) covers, an EFS project on Claude Models on Google Cloud (Google managed) refuses any request that lacks an active user profile. The profile's ID travels in the `anthropic-user-profile-id` header and identifies the end customer a request is made for.

Move the eval jobs to a different project. The EFS project is meant only for end customers with EFS, so your own traffic and the traffic of end customers without EFS both belong in other projects.